**Fields of a Claude API `tool_result` block**

The `tool_result` block returns a client tool's outcome to Claude inside a `user` message. Its `type` is `tool_result`. `tool_use_id` repeats the `id` of the `tool_use` block being answered. `content`, which is optional, holds the tool's output. `is_error`, also optional, is set to `true` when the tool failed or the call was invalid. A successful result looks like this:

```json
{
  "role": "user",
  "content": [
    {
      "type": "tool_result",
      "tool_use_id": "toolu_01A09q90qw90lq917835lq9",
      "content": "15 degrees"
    }
  ]
}
```